A university IT administrator wants a list of only the integrations that are switched on for staff in Claude. Her team has restricted individual tools extensively, and her filtered request fails with a 400.

She is using the `enabled` query parameter of List Connectors (`GET /v1/organizations/connectors`) in the Claude API. It returns only the Connectors, meaning remote MCP servers the organization has added, whose owner on/off switch has the given value. With that filter, the endpoint can return `too_many_connectors` (HTTP 400) because the organization has more connector tool restrictions than it can filter by. Sending the same request again will not help. The error's message says whether listing without `enabled` will; if so, she reads each connector's `enabled` field herself.

The Connectors API is in beta (`anthropic-beta: ce-connectors-2026-09-16`) and limited to Claude Enterprise organizations, excluding Claude Platform (Claude Console) organizations and those with HIPAA readiness enabled.